The first processed `user.tool_confirmation` event for a tool call is what the Python reference custom tool loop for Claude Managed Agents accepts as the allow-or-deny decision. The sender's identity plays no part, and a confirmation that is merely queued does not count yet. As a result, a script able to use an API key, a Claude API access token or a self-hosted worker's cloud credentials can approve its own call. Keep all three kinds of credential out of the script's reach.